**How do the initiating-coverage chart functions save their output?**

The example functions for charts 03, 04 and 28 (revenue by product, revenue by geography and DCF sensitivity) in Task 4 of the initiating-coverage skill, from Anthropic's anthropics/financial-services repository, all finish with the same four steps. They tighten the layout, save a PNG, close the figure and print a confirmation that names the file. Chart 28 ends like this:

```python
plt.tight_layout()
plt.savefig('chart_28_dcf_sensitivity_heatmap.png',
            dpi=300, bbox_inches='tight', facecolor='white')
plt.close()
print("✓ Created: chart_28_dcf_sensitivity_heatmap.png")
```

The `savefig` arguments set a resolution of 300 DPI, a tight bounding box and a white background. Only the filename changes among the three functions' endings.